The head of analytics at a grocery chain has a queue of requests that her small team can't clear. Anthropic's "Building Effective AI Agents" guide illustrates sequential workflows, where agents hand off along a defined path, with a hypothetical company automating such requests.

A stakeholder submits a request such as "Analyze Q4 sales performance by region". A scoping agent determines whether the analysis is descriptive, diagnostic, predictive or prescriptive and routes it to the appropriate pathway. A data engineering agent extracts data, cleans and validates it, and prepares analysis-ready datasets. An analysis agent then runs the analysis or flags complex requests for a human data scientist with a detailed handoff package. Results are either automatically validated and approved for distribution or queued for review by a senior data scientist. The final outputs are delivered to stakeholders through their preferred channels.